At a land conservation trust, the finance coordinator also looks after the Claude settings. She is ready to bring her coworkers in, but she is unsure what has to be done and what to say to them when their access arrives. Both points appear in Anthropic's on-demand webinar "Claude for Nonprofits: An Admin's Guide to Data Handling and AI Policy". The session covers the few steps needed for rollout, and it provides a short note for the admin to send staff when inviting them. This part sits alongside the webinar's written answers on data handling and its one-page AI use policy template. Since every step is identified as applying to Team, Enterprise or both, the coordinator can tell which rollout steps belong to her trust's setup.